While building a command-line tool that drafts release notes with Claude, a PHP developer has been scattering `echo` statements around every request to see what happens. She wants the activity printed in her terminal in a structured form.

OpenTelemetry tracing with the Anthropic PHP SDK covers this. A span is the record of one traced operation, and a tracer provider with a console exporter prints each SDK span to the console. The provider is assembled from three classes: `ConsoleSpanExporterFactory` creates the exporter, `SimpleSpanProcessor` wraps it, and `TracerProvider` takes the processor.

```php
use OpenTelemetry\SDK\Trace\SpanExporter\ConsoleSpanExporterFactory;
use OpenTelemetry\SDK\Trace\SpanProcessor\SimpleSpanProcessor;
use OpenTelemetry\SDK\Trace\TracerProvider;

$tracerProvider = new TracerProvider(
    new SimpleSpanProcessor((new ConsoleSpanExporterFactory())->create()),
);
```

She then registers `$tracerProvider` before the first Claude API call she wants traced, and the `echo` lines can go.